Which additional images get built during a Kubernetes upgrade of self-hosted Claude Managed Agents depends on the features in use. A deployment that moves files between sandboxes and the Files API needs an image from the new archive before its sandbox pods are able to start, and that image is `cma-filesync`. A deployment with the egress gateway must also build and push the gateway's image, tagged identically to the other images of the new release. Both tasks recur with each upgrade.